Trail-condition updates in a hiking app come from an agent launched each morning, and the backend receives a notification about every launch. To learn more, the handler lists the full history and guesses that the newest entry is the relevant one.

No guessing is needed. In Claude Managed Agents (beta header `managed-agents-2026-04-01`), each trigger attempt of a scheduled deployment writes a deployment run record with a `drun_` ID. A `deployment_run.*` webhook event carries that ID in `data.deployment_run_id`, and one call fetches the exact record. In the Python SDK, with `run_id` holding that value:

```python
run = client.beta.deployment_runs.retrieve(run_id)
print(run.created_at, run.session_id or run.error.type)
```

The raw HTTP form is `GET /v1/deployment_runs/{deployment_run_id}`. The record shows the created `session_id` on success or an `error` on failure. These webhook events cover scheduled runs only, since manual runs do not emit `deployment_run.*` events.